"Context anxiety" is a pattern Anthropic saw on Claude Sonnet 4.5: an agent would rush to finish as it neared the end of its context, cutting work short rather than using the room it had left. Anthropic's fix was to add context resets to the harness, which baked in an assumption that Claude needed help staying coherent near the limit. On Claude Opus 4.5 the behavior was gone, and the resets were just overhead. Anthropic cites the episode to show that an agent breaks down when its harness doesn't evolve alongside model intelligence.